**Our cost dashboard treats a `null` `workspace_id` as the default workspace. We're moving from the legacy Usage and Cost API to the Usage and Cost Analytics API on Claude Platform. Does that logic still hold?**

It doesn't carry over. The `null` convention belongs to the legacy Usage and Cost API, whose reports show `null` in `workspace_id` for the default workspace. The Usage and Cost Analytics API reports the default workspace's usage and cost under that workspace's actual ID, which starts with `wrkspc_` like every other workspace ID.

Update the dashboard to match on the default workspace's ID when it reads Analytics API data. If you combine figures from both APIs, map the legacy `null` to that `wrkspc_` ID so the default workspace isn't shown as two separate entries.